**Q: I just started looking at the legal-clinic plugin in Anthropic's claude-for-legal repo. There's a `handoffs/` directory in there. What goes in it?**

It holds end-of-semester case handoff memos. The legal-clinic plugin, titled Claude for Law School Clinics, is built for clinics where law students handle cases under a supervising professor and turn over every semester. A handoff memo is the document that carries one case from the departing student to the incoming one. Inside `handoffs/`, the memos are grouped by term: every semester gets a folder of its own, and each active case gets one memo in that folder.